Questions about failing security controls and the steps to remediate them get instant answers from a prototype that the trust management company Vanta deployed internally, its Claude case study reports. The prototype is built on the Model Context Protocol, abbreviated MCP. Extending the same capabilities was the purpose of a public MCP server that Vanta still had in development when the case study was written.